**Common MCP issues and fixes in the mcp-integration skill**

The plugin-dev plugin's mcp-integration skill lists fixes for three common issues with Model Context Protocol (MCP) servers in Claude Code plugins.

- **Server not connecting:** check that the URL is correct, verify that the server is running (stdio servers), check network connectivity, and review the authentication configuration.
- **Tools not available:** verify that the server connected, check that tool names match exactly, run `/mcp`, and restart Claude Code after config changes.
- **Authentication failing:** clear cached auth tokens, re-authenticate, check token scopes and permissions, and verify that environment variables are set.